The Zoom plugin's meeting-bots guide, part of the anthropics/knowledge-work-plugins repository, lists queue management and health monitoring among its scaling considerations for bots that join Zoom meetings. For queue management it recommends using a message queue for bot assignments and names Redis and RabbitMQ as options. For health monitoring it recommends implementing heartbeat checks for bot instances.